**Q: My understanding is that the review queue in Claude for Law School Clinics is optional. Correct?**

That is correct. In Anthropic's Claude for Law School Clinics plugin, `/supervisor-review-queue` is an optional command for the professor, used only if the clinic has enabled formal review. Formal review is one of three supervision models. Where it is enabled, the command shows the professor what student work is waiting and offers three actions: approve, edit or return. Going without the queue does not remove supervision, because the README says nothing leaves the clinic without passing through the supervision model the professor set at setup.